Generating an API key or changing who belongs to the organization happens on the AWS side for Anthropic's AWS-billed platform. For a key, go to the AWS Console, or authenticate requests with AWS credentials instead. For membership, use AWS IAM. Neither task is done in the Claude Console when the organization is on Claude Platform on AWS.